**Skipping workspace restrictions on day one**

*We're racing to finish Anthropic CMEK on AWS. Can we ship without naming individual Claude workspaces in the KMS key policy, or is setup incomplete until we do?*

You can ship without it. In Anthropic's CMEK (customer-managed encryption key) setup on AWS KMS, limiting the key to particular workspaces is optional. The mechanism, when you want it, is a condition in the key policy that names the workspaces allowed to use the key.

Know the trade-off before you skip it: the key policy from setup lets every workspace in your organization use the key. If you add the restriction later and the key already protects data by then, the policy needs one more statement in addition to the conditioned one.